Two administrators share Office duties at an agency whose Claude for Government host answers to both an older name and a newer one. Each downloaded the install file from the name they had bookmarked, each deployed it, and the agency now has two Claude add-ins.

This is how Claude for Microsoft 365 behaves in Claude for Government, where it is in early access. The install file is the manifest, a small XML file that tells Office where to load the add-in from, served at `/office/manifest-fedstart.xml`. The add-in's identity follows the host name in the download address, so files downloaded under two names install as two separate add-ins.

When a host answers to more than one name, administrators should pick one name and always download the manifest from it. The pair agree on a single address for every later download.